A consultant named Devraj sets up Claude Desktop on 3P for several client companies, and each one wants Claude to work with its mail and files. He has noticed two ways to connect them and needs a rule for picking one.

The two options are the remote Microsoft 365 connector and the local Microsoft 365 connector. The remote one is hosted by Anthropic, so data in transit passes through Anthropic's US-based infrastructure, although Anthropic does not collect or store it.

Two conditions point to the local connector. First, an organization that wants all Microsoft 365 traffic to stay between the user's device and Microsoft should use it. Second, an organization that follows HIPAA compliance should use it, because the Anthropic-hosted Microsoft 365 server has not been evaluated for HIPAA compliance. Devraj asks each client about both conditions before he starts any setup.